**Q: We're rolling out Claude Code to the whole engineering team behind a Claude apps gateway. Do I have to buy everyone a Claude subscription or hand out API keys first?**

No. Developers who connect through a Claude apps gateway don't need a subscription, an API key, or a claude.ai account. Each person connects from their own laptop with a single browser sign-in, using their corporate work account at your identity provider.

This works because model requests from Claude Code travel through the gateway, which calls the model provider with your organization's upstream credential. That credential, whether a cloud credential or an API key, lives only in your infrastructure. Keep in mind that Claude Code uses one sign-in at a time, so a gateway sign-in takes the place of a Claude for Teams or Enterprise login.